**Showing "getting a second opinion" in a live timeline**

An incident-response console displays what its agent is doing. The developer sees a short-lived thread he never created and wants to label it properly.

That thread is an advisor consultation in Claude Managed Agents (beta; no advisor models on Amazon Bedrock). The advisor is a model the session's primary thread consults mid-turn. For each consultation the platform spawns a thread named `anthropic.advisor`, which terminates itself on completion. Events typically arrive in this order:

1. `session.thread_created`
2. `session.thread_status_running`
3. `agent.thread_message_received` (the advice, delivered to the primary thread)
4. `session.thread_status_idle` (`stop_reason: end_turn`)
5. `session.thread_status_terminated`

To recognize them, he matches the reserved name. Lifecycle events carry it in `agent_name` (Java and PHP: `agentName`; C# and Go: `AgentName`). The advice delivery carries it in `from_agent_name` (Java and PHP: `fromAgentName`; C# and Go: `FromAgentName`).